**We keep our business definitions in Atlan and we've been organizing things as a data mesh too. Can the Claude Code plugin help with either of those, or is it just for finding tables?**

It handles both, in addition to search. For business definitions, the Atlan plugin for Claude Code offers glossary management, which covers glossaries, terms and categories. An example request is "Create a glossary term called 'Monthly Active Users' with a definition". On the data mesh side, the plugin's operations cover domains and data products, so you could ask it to "List all data products in the Finance domain".